**Q: I'm new to skills and just want to try the clinical trial protocol one on my own Claude account. I've downloaded the ZIP. What do I click?**

As an individual Claude user, open skills in Claude and select Add. Choose the upload option, then select the skill zip file, which here is the `clinical-trial-protocol-skill` ZIP containing the Clinical Trial Protocol Draft Generation skill. Since it's a sample skill, review it thoroughly and adjust it to your workflow before you upload. If skills or the Add option don't appear, search Settings for "Code execution" and make sure it's on. On a Team or Enterprise plan, contact your team admin about that.